**Allow "Always allow" for connector tools (Claude Cowork setting)**

Allow "Always allow" for connector tools is an organization setting specific to Claude Cowork that gates write-capable connector tools. It's off by default, and Enterprise custom role grants can't override it. While it stays off, write-capable tools work in Cowork, but "Allow for all tasks" is grayed out and members approve those tools per task. This holds even when the organization-wide tool policy and every role grant are "Always allow."